A contractor's bill with a December date that gets paid in January counts toward the January year's 1099 total, because those totals follow the payment date. To catch such bills in Xero, Claude is told to fetch bills from the calendar years on each side of the boundary and add them up for each contact by year of payment. The date comes from the payments recorded on the bill, or `fully_paid_on_date` if the connector offers that field. This rule is in the Connector Query Guide of the tax-season-organizer skill, part of Anthropic's small-business plugin.